# Decision guide: your own compute won't connect to Claude Science

In Claude Science (beta), "your own compute" covers servers, lab machines, and clusters that you connect so that Claude can run code on them. The **Add compute** command, run on the machine, makes the connection. Find the row that matches your situation.

| Situation | What to do |
|---|---|
| The machine is missing from the list or has stopped responding | Rerun **Add compute** on it, and confirm that you signed in there with the same Claude account and organization |
| The machine is signed in to the wrong account | Append `--switch-account` to the **Add compute** command |
| Claude reports that the chat can't use the machine | Begin a new chat on claude.ai in a browser |
| The target is Windows Subsystem for Linux (WSL) | Run **Add compute** in the Ubuntu terminal, and don't close the terminal |
| Setup needs `sudo`, which you lack | Have the machine's admin run the line printed in the terminal, then rerun **Add compute** |
| The cluster's login node doesn't let programs keep running | Start a job with `srun --pty bash -l`, and run **Add compute** there |

Four rows come with conditions.

**Accounts.** Signing out of Claude Code doesn't switch the account, so the flag is needed.

**WSL.** If the Ubuntu terminal method fails, connect over SSH. Smaller jobs can use the virtual machine on your PC.

**`sudo`.** The admin's line installs bubblewrap, the tool that sandboxes the code Claude runs.

**Clusters.** The compute node has to reach the internet, and the end of the job is also the end of the connection.